How do you test a stop control against an agent that is busy? A developer of a recipe-planning app tried sleeping two seconds before stopping the run, but the timing landed somewhere different on each test.

The Claude Managed Agents reference example `interrupt.ts` keys off the event stream instead of a clock. It works in three steps. It sends `user.interrupt`, the event that asks a session to stop, the moment it sees `span.model_request_start`. It then drains the stream to idle, because the session keeps running until a safe boundary. Finally it verifies the result with `sessions.retrieve()`. The trigger looks like this in TypeScript:

```ts
if (event.type === 'span.model_request_start') {
  await client.beta.sessions.events.send(session.id, {
    events: [{ type: 'user.interrupt' }],
  })
}
```

When draining, break on `session.status_terminated`, or on `session.status_idle` whose `stop_reason.type` is not `requires_action`.